**The `left_click_drag` action**

`left_click_drag` is an action of the `computer` toolset in the Claude Messages API. It clicks and drags the cursor from `start_coordinate` to `coordinate`. Both are arrays of exactly two numbers, (x, y), with x counting pixels from the left edge and y counting pixels from the top edge. The call is a `ComputerLeftClickDragToolUseBlock` and its input is a `ComputerLeftClickDragInput`.

```json
{ "start_coordinate": [100, 200], "coordinate": [500, 200] }
```